To let people fire off Claude sessions in the cloud, DoorDash invested in virtual machines in its own cloud where each session is approved by security and has access to the right tools. The same platform powers the company's AI code review agent. Co-founder Andy Fang told Anthropic's Boris Cherny that it was built with the Claude Agent SDK and Claude models, and that this internal platform is called Flex.